**After I upload my financial documents, what do I actually get back? And can it replace my advisor?**

Claude Opus 5.5 gives you three things: a working financial model with probability distributions across a range of modeled scenarios, an interactive scenario explorer, and a clear action plan.

It doesn't replace an advisor. The analysis rests on the inputs you provided and on general financial principles, and it doesn't account for your full financial picture, tax situation or personal circumstances the way a licensed advisor would. Take any strategies to a fee-only financial planner or CPA before changing your plan.